**Troubleshooting custom widgets in Claude for iOS**

These entries cover the Home Screen widgets that Claude makes in a chat for iPhone and iPad, a beta feature on the Pro, Max, and Ultra plans.

**Claude doesn't appear in the Add Widget list.** iOS hides the widgets of any app that requires Face ID or Touch ID. Touch and hold the Claude icon and tap "Don't Require Face ID."

**Claude appears, but Widgets doesn't.** The software is too old. Update to iOS 26.4 or iPadOS 26.4 or later, and install the latest Claude app. The extra large size has a higher requirement: an iPhone with iOS 27.

**"This widget isn't available for this account."** Your plan doesn't include widgets.

**"Fix with Claude."** This may appear when a widget fails to load. To fix a widget, you can ask Claude in the chat where you made it, or open it in Artifacts and type the change in the box at the bottom, which starts a new chat.

**"Can't reach" a connector you added yourself.** A connector is an app connected to Claude. Give yours a short, plain name and try again.

**A website doesn't work in the widget.** One possible cause is that some widgets can't use sites that need a key.

**"Tap to use location," "Turn on location," or "Allow location for widgets."** Tap the message.

**A location request shows on a widget that doesn't use location.** iOS asks for location access once for Claude widgets, and the request may land on such a widget. When the Claude app has no location access yet, iOS asks for that as well.